**Welcome memo for an engineer joining a Claude Mythos 5.2 project**

You will hear two model names in our meetings, so here is how they relate. Anthropic offers one model under both names: Claude Fable 5.2 and Claude Mythos 5.2 share the same specifications and the same pricing. The difference is who may call it. Mythos 5.2 is open only to organizations that Anthropic has verified through one of its verification programs, and the Cyber Verification Program is one example of such a program.

Anthropic lists the lifecycle status of Mythos 5.2 as "Active (verification required)". An organization that wants access applies to whichever verification program covers its use case. If a partner company asks how to get the model, tell them to find the program that matches their own work and apply there.

Two dates belong on your planning calendar. Anthropic released Claude Mythos 5.2 on November 9, 2026. The retirement commitment is "not sooner than November 9, 2027". Read that second date as the earliest possible retirement, not as a scheduled shutdown.

Also keep in mind where the model's knowledge ends. A *reliable knowledge cutoff* is the date through which a model's knowledge is most extensive and reliable. For Claude Mythos 5.2 that date is June 2026, and its training data cutoff is June 2026 too. Claude Fable 5.2 and Claude Haiku 5.5 have the same June 2026 reliable cutoff. Claude Opus 5.6 and Claude Sonnet 5.6 reach further, to October 2026. An event from August 2026 therefore falls after the cutoff of Mythos 5.2 but before the cutoffs of Opus 5.6 and Sonnet 5.6.